**Does an administrator have to be involved to connect Microsoft 365 to Claude?**

The answer depends on the kind of Microsoft account. A person signing in with a personal Microsoft account can skip administrator involvement entirely, although members of Team and Enterprise plans won't see personal accounts offered. A person using an account issued by an employer or a school depends on a Microsoft Entra tenant, and that is the case where the admin setup for Claude's Microsoft 365 connector applies.